**Getting a note written on the Mac onto the phone**

Aiko plans her family's camping trip at her desk, but she will need the packing and grocery list on her phone while standing in the store. She wonders what she has to install or configure on her iPhone so that a note Claude writes will show up there.

Her phone needs no setup. With the "Read and Send iMessages" and "Read and Write Apple Notes" extensions, Claude for Desktop on a Mac reads Messages threads and writes Apple Notes on the computer. The phone stays in step as long as one condition holds: Messages and Notes must sync over iCloud.

So Aiko asks Claude on her Mac to read the family thread and save the list to Notes. Provided that both apps sync over iCloud, she can open the same note on her phone when she goes shopping.